**Walkthrough: A Data Question Travels Through Block's goose Loop**

Suppose a member of a Block product team has a question about company data and does not know SQL, the query language for databases. Anthropic's case study on Block describes the parts that answer it: codename goose, Block's open source AI agent, and Claude running on Databricks. The Claude models Block used at the time were Claude 3.5 Sonnet and Claude 3.7 Sonnet.

1. **Access.** The employee needs no personal API key. Bradley Axen, Block's Principal Data and Machine Learning Engineer, explained that Block connects to Databricks through OAuth with short-lived credentials, which gives every employee access to the large language models (LLMs). Block counted this security as critical to its choice, and it also lets the company make new models available to everybody at once.
2. **Model call.** The LLM runs through a Databricks endpoint and is connected to goose.
3. **Query.** The model writes the SQL and sends it to the data endpoint. This is the return leg of what Axen called "a complete workflow loop," in which goose calls back to Databricks to access databases and datasets.
4. **Answer.** Insights come back to the employee, who did not have to wait for a data scientist.

A machine learning engineer follows a related route for a harder task. Block's engineers built an MCP server, a connector between goose and an internal system, that teaches the LLMs on Databricks how to submit code to Beacon, an internal Block service. With it, the engineer can create sophisticated data features without deep knowledge of Block's backend systems.